Where a developer asks for faster Claude output depends on the product in use. For a direct Messages API call, the setting travels on the request itself. For an agent in Managed Agents, it belongs to the agent's model object. In both places the setting reads `speed: "fast"`, and in both it enables fast mode, which raises output tokens per second by up to 2.5x at a premium price. The chosen model has to support fast mode on the platform being used; Claude Fable 5.2, Claude Mythos 5.2 and Claude Opus 5.5 are among the supported models.